**Who does what when Claude puts a meeting on a calendar**

Picture a user who asks a Claude-based assistant to book a meeting. The application forwards the message to the Claude API together with a `tools` array that lists `create_calendar_event`. Claude answers with a `tool_use` content block that names the tool and supplies its input. Nothing is booked until the developer's own code takes that input and runs the tool, which in a real system means calling a calendar API. Afterward the application makes another request, placing the output in a `tool_result` block. These four steps together are called the tool use lifecycle.